**10,000 ms, 1,000 ms and 999 in Zoom throttling code**

Three numbers govern the pause once Zoom API quota dips under 10%. A wait derived from the `X-RateLimit-Reset` header is honored only if it is above zero and shorter than 10,000 ms. A flat 1,000 ms pause applies when the response lacks that header. The value 999 stands in for a missing `X-RateLimit-Remaining` or `X-RateLimit-Limit`.

```javascript
const remaining = parseInt(response.headers.get('X-RateLimit-Remaining') || '999');
const limit = parseInt(response.headers.get('X-RateLimit-Limit') || '999');
const waitMs = (parseInt(resetTs) * 1000) - Date.now();
```

In the last line, `resetTs` holds the reset header's Unix timestamp. These values belong to `throttledRequest`, the proactive throttling function in the partner-built Zoom plugin's rate-limiting guide (anthropics/knowledge-work-plugins).